Refusing any upload whose tag can't be read sounds like a tidy rule to a developer at a historical publisher, who expects it to stop locked files and little else. It is both wider and narrower than that.

In Inference hooks file checks (beta, Claude Enterprise), `unreadable` in `sensitivity_labels.type` means the file can hold a Microsoft Purview sensitivity label but Anthropic couldn't read one. An AI security server that denies it blocks:

- old Office files with no label
- encrypted newer Office files and PDF files that need a password or key, if they have no readable label
- files with any other `unreadable` reason, such as damaged files

Some encrypted files escape the rule. A PDF that opens with no password normally gives `found`, and an encrypted ZIP file normally gives `not_applicable`, so those need handling under their own answers.